**Q: How do I install plugin-dev? Is there a way to run it from a local folder?**

The README for plugin-dev, Anthropic's toolkit for developing Claude Code plugins, gives two options. The first installs it from claude-code-marketplace:

```bash
/plugin install plugin-dev@claude-code-marketplace
```

The second is for development and uses the plugin directly, with no marketplace install:

```bash
cc --plugin-dir /path/to/plugin-dev
```

In that second command, `/path/to/plugin-dev` is a placeholder for the directory where your copy of plugin-dev lives. Choose the `/plugin install` form for the marketplace version, and the `--plugin-dir` form when you are doing development with a local folder.